**Deleting a resource from a Managed Agents session**

The beta part of the Claude API includes an endpoint named Delete Session Resource, which removes one resource from a Managed Agents session. Its method and path are:

```
DELETE /v1/sessions/{session_id}/resources/{resource_id}
```

Two path parameters identify the target, and both are strings. `session_id` names the session, and `resource_id` names the single resource inside that session to delete. Because the path holds exactly one resource ID, each call deletes one resource.

Three request headers are defined for the endpoint, and each is optional:

| Header | Type |
|---|---|
| `anthropic-version` | string |
| `anthropic-beta` | array of AnthropicBeta values |
| `anthropic-workspace-id` | string |

The endpoint confirms a deletion by returning an object of type `BetaManagedAgentsDeleteSessionResource`. That object has three fields. The field `type` is a fixed literal that always reads `"session_resource_deleted"`. The field `session_resource_id` carries the ID of the deleted resource. A third field, `id`, is deprecated in favor of `session_resource_id`.

The names on the two sides of the call differ, which is worth remembering when writing a client. In the URL the resource's ID is called `resource_id`, while in the confirmation object the current name for it is `session_resource_id`.